The string shorthand for `agent`, such as `"agent_abc123"` or `agent.id`, starts a Claude Managed Agents session on the agent's latest version. The object form `{type: "agent", id, version}` fixes the session to the version that it names instead. Both forms are passed at session creation, and the TypeScript example shows them side by side.

```ts
// latest version
await client.beta.sessions.create({
  agent: "agent_abc123",
  environment_id: environmentId,
});

// pinned version
await client.beta.sessions.create({
  agent: { type: "agent", id: agent.id, version: agent.version },
  environment_id: environmentId,
});
```